Your own callback can take over the token request when a self-hosted Claude Managed Agents server can't express everything that your OAuth token endpoint needs. Normally, under the `oauth_exchange` supplier, the callback returns a signed assertion and the server swaps it for a short-lived access token. In the alternative arrangement, the callback obtains the access token and places it in the reply's `assertion` field, and the server passes it on to the model gateway. You select this arrangement by omitting `exchange` from `inference.credentials` in the settings file.